Before lunch, André left Claude Code partway through a refactoring answer and moved the conversation out of his terminal. It crashed soon after, and hours passed before it came back up. He wonders whether it will carry on with that half-finished answer and whether it knows anything happened.

Claude Code v2.1.211 set two behaviors for background sessions, which run without a terminal and appear in agent view, the research-preview screen opened with `claude agents`. A session restarted after a crash began being told that it was restarted. And a restarted session that had been backgrounded with `←` or `/background` stopped resuming an interrupted response older than about an hour. André's interrupted answer is well past that age, so it doesn't resume; he can attach to the session's row and send a new prompt.